**Q: I'm annotating a map of every API route our app touches. When we inject operator instructions halfway through a Claude chat, what route do the retention terms attach to?**

Put the note on `/v1/messages`. The feature you're using is called mid-conversation system messages, and its data handling terms list a single applicable endpoint: `/v1/messages` requests that include messages with `role: "system"`. In other words, it is the ordinary Messages API route, with a system-role entry appended to the `messages` array where the new instruction should begin to apply. For those requests, the feature is HIPAA eligible and eligible for zero data retention (ZDR), and the ZDR eligibility has restrictions for Covered Models. No second route appears in the terms for this feature.